**Which GitHub App to use for Claude Tag on GitHub Enterprise Server**

*Q: I've installed Anthropic's Claude GitHub App on a github.com organization before. How do I install that same app on our GitHub Enterprise Server for Claude Tag?*

You don't install Anthropic's app there. On GitHub Enterprise Server (GHES), you create a GitHub App on your own instance, and it takes the place of the Claude GitHub App. Claude Tag shares this setup with Claude Code, so the steps for creating and registering the app are in the Claude Code GitHub Enterprise Server guide. Two limits apply. The GHES instance must be reachable from the public internet, and registering the host isn't fully self-serve, so contact your account team if the guide leaves you stuck.